The cost of a Claude classifier refusal, a response that ends with `stop_reason` set to `refusal` after a safety check declines the request, turns on two things. Timing is the first: a refusal that interrupts the response partway through is billed. Category is the second: `stop_details.category` names the policy area when there is one, and certain categories are billed even if the refusal arrives before Claude has produced any output.